**Design note: credentials, telemetry and updates for Claude Desktop behind an inference gateway**

*Context.* Our Claude Desktop fleet sends inference through a gateway and signs in with an OIDC identity provider (IdP) that is not Microsoft Entra ID. We deliver settings as JSON from a bootstrap server, which is the remote configuration channel, and all devices run v1.30096.1.

```json
{
  "inference": {
    "credential": {
      "authFlow": "browser",
      "oidc": {
        "resource": "https://gateway.example.com"
      }
    }
  },
  "otlp": {
    "authMode": "none",
    "headersHelper": "/usr/local/bin/otlp-headers.sh"
  },
  "autoUpdate": {
    "viaUpdatesHost": true
  }
}
```

*Sign-in flow.* `inference.credential.authFlow` takes `browser` or `broker`, and we chose `browser`. In MDM (plist or registry) form, the gateway key is the enum `inferenceGatewayOidcAuthFlow`. Its counterpart for the Workforce Identity sign-in flow is `inferenceVertexWorkforceAuthFlow`. Both were added in v1.25927.0 (2026-08-04).

*Token audience.* We want the access token limited to the gateway. The `resource` value is an RFC 8707 resource indicator that the app sends at gateway sign-in and at token refresh, so the IdP audience-restricts the token. Version v1.30096.1 (2026-08-13) added it as the MDM subfield `inferenceGatewayOidc.resource`. If we move to Microsoft Entra ID, we must remove it, because it should stay unset for that provider.

*Telemetry.* The same release added two OpenTelemetry keys. The enum `otlpAuthMode` sets collector authentication to `none` or `inference-credential`, and the string `otlpHeadersHelper` names the OpenTelemetry headers helper script.

*Updates.* The boolean `updateViaUpdatesHost`, from v1.26832.0 (2026-08-06), has the app check releases.claude.com for updates.